# Self-Check: True or False on Claude Desktop v4.4212.0

Each statement concerns Claude Desktop v4.4212.0, released on 2026-10-29.

**1. "Local network access" is a single switch for the whole built-in browser.**
False. The release added it to the browser's menu as a per-site setting, with a question on a site's first attempt. It serves sites that talk to devices on your network and sign-in pages that check a desktop agent such as Okta Verify.

**2. Everyone can import Cowork's notes into Claude memory.**
False. The notes joined the import from Claude (third-party) only where device management turned it on and no HIPAA restriction applies. Settings > Import then shows them, and it can add them to Claude memory where memory import is available.

**3. The Share menu gained Send to options for partner apps such as Canva.**
True, when a Claude Doc is open on its own page.

**4. GNOME users lost keyboard access to the application menu.**
False. F10 continues to open it. Only the lone Alt press was removed, so that an Alt+Shift keyboard layout switch no longer brings up the menu.

**5. Every SSH connection in Code got a longer second try.**
False. The change covered connections through a proxy command or jump host, on Mac and Linux, where the SSH config has no ConnectTimeout. Its purpose was to give a slow route time to come up.

**6. The sign-in dialog for a jump host (ProxyJump) closes after 30 seconds.**
False for this version, which removed that behavior.